Every tool in Dele's bookkeeping-reports MCP connector sits behind a customer login. He wonders how anyone at Anthropic could try those tools without an account on his service.

The answer arrives by email. When a connector in the Claude directory is escalated to Verified review and it needs sign-in, an Anthropic reviewer emails the connector's author to ask for test access. Verified review is the slower, higher-touch review in which reviewers run a functional test of each tool, and a connector that requires sign-in cannot be exercised without a way in.

Escalation is assessed automatically for listings flagged as highly useful to Claude users, and by default a submission is approved as a Community connector after an automatic scan. Dele should watch for the reviewer's email and be ready to supply test access when it comes.